Even after an Enterprise admin enables "Always start with the default model and effort level," a user opening an existing chat project in Claude lands on the model they chose there last time rather than the organization default. A brand-new project, or a new Cowork task inside a project, does begin on the default model. The difference arises from per-project model selection, which Claude stores separately for every user.